When an update to a Claude Managed Agents session on Amazon Bedrock (beta) alters one or more fields, the changed configuration takes effect starting with the next turn. A client reading the session's server-sent event stream learns of such a change through the session updated event, whose object type is `BetaManagedAgentsBedrockSessionUpdatedEvent`. The condition for emitting it is that at least one field actually changed.